**Q: List of browser tools in Claude Code with Chrome. Where?**

Use the `/mcp` command. The Chrome integration appears in Claude Code as an MCP (Model Context Protocol) server named `claude-in-chrome`, and you can view its tools in three steps:

1. Run `/mcp` at the Claude Code prompt.
2. Select `claude-in-chrome`.
3. Select **View tools**.

That lists the browser tools Claude can use. The `/chrome` command does a different job: it lets you check the connection status, manage permissions, reconnect the Claude in Chrome extension, or choose which connected browser to use.